PROPOSE-DETECTORS.md describes the "propose new detectors" step of the fraud-detection skill, which belongs to the healthcare plugin in Anthropic's anthropics/healthcare GitHub repository. The skill already has 22 deterministic detectors, numbered D1 to D22, that flag claims patterns for investigators. This step is run after a sweep, meaning a completed pass of those detectors over a claims dump, and it mines the data for patterns that none of the 22 covers.